Create, switch and check, delete: that sequence moves a program from one organization-management credential to another on Claude Platform. The new secret is made first. The program then starts sending it, and you confirm that its requests succeed. Only after that is the previous secret removed. This three-step order is how you replace an Admin API key, and it holds both for a Console Admin API key in a Claude Console organization and for an Enterprise Admin API key in a Claude Enterprise organization.